Yuki, a freelance web developer on the Max plan, wants Claude to respond on her GitHub repository and wonders whether an Anthropic API key is the only way to sign in. The Claude Code Action setup guide says to choose one of two repository secrets for authentication. `ANTHROPIC_API_KEY` holds an Anthropic API key, which starts with `sk-ant-`. `CLAUDE_CODE_OAUTH_TOKEN` holds a Claude Code OAuth token, which Pro and Max users can generate locally with this command:

```
claude setup-token
```

Since Yuki is a Max user, she runs the command on her machine and saves the resulting token as a secret named `CLAUDE_CODE_OAUTH_TOKEN`. She does not need to add the API key secret as well.